**Checking whether Inference hooks was enforcing, and on what**

Two questions come up when reviewing a change to an organization's Inference hooks configuration: was enforcement on afterwards, and did inspection cover responses or only prompts? The Claude Compliance API answers both in the `inference_hooks_config_updated` activity. Enforcement after the change is the boolean `enabled`. The inspection scope is `enforcement_mode`, set to `prompt_only` or `prompt_and_response`. This excerpt shows enforcement on for prompts alone:

```json
{
  "type": "inference_hooks_config_updated",
  "enabled": true,
  "enforcement_mode": "prompt_only"
}
```